"ROM — rough order of magnitude. Path A: text specs, no drawing. Not a firm quote and not releasable as one." An estimator sees this wording as the opening line within the internal sheet's delimiters whenever a quote line was priced from written specifications without a drawing. Nothing else changes in how hours are sourced: the ladder of rungs is applied normally and each hour keeps its usual label. The rule covers path A lines in quote-build, a skill of the Claude for Manufacturing plugin.